**Our cloud engineer is building the AWS KMS key for Claude and asked me for an "org ID." Which value is that, and where do I find it?**

They need your Anthropic organization ID, which goes into the key policy for customer-managed encryption keys (CMEK). Send the bare UUID and leave off the `org_` prefix.

There are two places to copy it from. In the Claude Console, open the Organization settings at platform.claude.com/settings/organization. In claude.ai, go to **Organization settings** and open the **Organization and access** page. Your engineer substitutes the UUID for the `<ORGANIZATION_UUID>` placeholder in the policy's `kms:EncryptionContext:anthropic:org_uuid` condition.